The tunnel client maximum on a Claude Enterprise MCP tunnel is 4 at a time, where every pod or host that runs the tunnel stack counts as one client. Plan for 3 at most, totaled across all clusters and hosts, since a change can add one. Exceeding 4 may not show up right away: a tunnel client can connect at first and then be refused at a later reconnection.